"Proof before passing" is a rule in the example CLAUDE.md of Anthropic's repository anthropics/cwc-long-running-agents, which sets conventions for a long-running Claude Code agent. Under it, a test is only "passing" after Claude has completed three steps:

1. Run it against the live app, with a Playwright screenshot or equivalent.
2. Opened the resulting screenshot or console log with the Read tool.
3. Confirmed that it shows what it should.